A finished, usable piece of work that the teacher owns, plus a record of the path to it, is what one exercise in Claude Academy's AI Fluency for K-12 Educators course aims to produce. Participants choose a real task, run the full workflow on it, and then debrief. In doing so they combine Delegation, Description, Discernment, and Diligence after practicing each alone. The exercise is titled "End-to-end 4D workflow."